**Q: Calling the Claude API's federation token endpoint by hand, no SDK. Minimum JSON body?**

For a Workload Identity Federation (WIF) exchange, `POST /v1/oauth/token` always needs four fields:

```json
{
  "grant_type": "urn:ietf:params:oauth:grant-type:jwt-bearer",
  "assertion": "eyJhbGciOiJSUzI1NiIs...",
  "federation_rule_id": "fdrl_...",
  "organization_id": "<your organization UUID>"
}
```

`grant_type` never changes from the value shown. `assertion` carries the OIDC JWT that your identity provider issued. `federation_rule_id` is the tagged ID, beginning with `fdrl_`, of the federation rule the server should evaluate. `organization_id` is your Anthropic organization's UUID.

Two other fields exist. `service_account_id` is optional, and `workspace_id` becomes required when the rule is enabled for all workspaces or for more than one.